**The internal cost-basis sheet**

The internal cost-basis sheet is the estimator's document from the `quote-build` skill in Anthropic's Claude for Manufacturing plugin. It holds the full cost buildup with every source cited, the comparable prior jobs used and how they differ, the margin applied, and every assumption made. It also carries the figures block: every count of orders, lines and comparables, and every extended figure, each with the filter or arithmetic behind it. The figures block is internal only and never appears in the customer quote.